**Reacting when a Zoom user changes camera or video settings**

Switching cameras, flipping the "Original ratio" toggle or flipping the "HD" toggle all change a Zoom user's video, and a layout drawn with the Layers API may then need redrawing. The Zoom Apps SDK reports each such change along with the incoming video's width and height in device pixels, found at `event.media.video.width` and `event.media.video.height`. According to the Layers API reference in the Zoom plugin (anthropics/knowledge-work-plugins), the event to listen for is `onMyMediaChange`.

```javascript
zoomSdk.addEventListener('onMyMediaChange', (event) => {
  // read event.media.video.width and event.media.video.height
});
```